**Expressing "fast, preferably Sonnet" in MCP sampling**

A Model Context Protocol (MCP) server might care most about speed, need moderate capability and worry less about cost, while favoring a Sonnet-class model and accepting any Claude model otherwise. When it asks the client for a completion through sampling (deprecated in protocol version `2026-07-28`), it rates speed 0.8, intelligence 0.5 and cost 0.3, then lists two advisory hints in order. Together these form the model preferences object:

```json
{
  "hints": [{ "name": "claude-3-sonnet" }, { "name": "claude" }],
  "costPriority": 0.3,
  "speedPriority": 0.8,
  "intelligencePriority": 0.5
}
```